To see events from a Claude Managed Agents session as they happen, a client needs a connection that remains open while the agent works. The server sustains such a connection by sending heartbeats at intervals, and the events arrive in the Server-Sent Events format. The route that provides this real-time, long-lived feed is `GET /v1/sessions/{id}/events/stream`.